Rafael administers workstations for a university lab. He wants the program that generates Claude Code's rules to be checked again every ten seconds, so that changes land almost instantly. He also wonders how to switch the checking off during exam week.

The relevant Claude Code managed setting is `policyHelper.refreshIntervalMs`, which controls how often the policy helper, an executable that computes managed settings, is re-run in the background. It takes an integer number of milliseconds. Ten seconds is too short, because any nonzero value must be at least `60000`, which is one minute. A value of `0` disables refresh. By default the key is unset, and Claude Code runs the helper once, at startup.

The shortest interval Rafael can use looks like this in `managed-settings.json`:

```json
{
  "policyHelper": {
    "path": "/usr/local/bin/claude-policy",
    "refreshIntervalMs": 60000
  }
}
```